**Raw HTTP: header for listing files by session?**

*No SDK. Claude API file listing, filtered to a Managed Agents session via `scope_id`. Anything special to send?*

Yes, include this header on the request:

```
anthropic-beta: managed-agents-2026-04-01
```

The `scope_id` filter, set to a session's ID, limits the listing to that session's files, and using it requires the header for Managed Agents, which is in beta. Other Files API requests need no beta header because that API is out of beta, so this one is easy to miss. The former Files value, `files-api-2025-04-14`, is a different header: requests sending it get the old beta response shapes, and the session filter calls for `managed-agents-2026-04-01`.